On one engineering team, Farah writes code in Cursor, a colleague uses Codex, and the product manager chats with Claude. They would like a common store of memory and documents, but they worry that any such tool will lock them into a single assistant.

Meko, the shared-context platform listed as a plugin in the Claude marketplace, is reached through a remote MCP endpoint. MCP is the connection method these agents use to reach outside tools, and the condition for using Meko is that the agent be MCP-capable. Any MCP-capable agent can use it, and Meko names Claude, Cursor and Codex, along with other AI chat apps with MCP. All three of the team's tools appear on that list, so each teammate can keep a preferred tool while reaching Meko through its remote endpoint.